Priya runs releases for a small game studio. She prints build status into a separate terminal window and wants it inside Claude Code instead, in a panel she can glance at while she works.

A Claude Code mod fits this. A mod is a plugin whose hooks module exports `register(on, options)`, and it draws interface through a `ui.render` hook. That hook returns a tree, and the building blocks of the tree are called elements. They include `Box`, `Text`, `Button`, `Code`, `Input`, `Select`, and `Svg`.

Priya checks `e.component` in the hook to see which render site, meaning which extension point in the interface, is being drawn, such as `Pane`. She then returns a tree assembled from elements. To learn an element's props, she searches the mods type declarations for its name followed by `Props`, such as `ButtonProps`.